To understand what a computer use model really sees and decides, draw its predicted click positions on the original screenshots and keep complete logs of the transcripts. This approach is meant for cases where the usual click fixes have been applied and behavior remains unpredictable. Anthropic recommends it for Claude Opus 4.7 and the Claude 4.6 family in its computer and browser use best-practices guide, published May 13, 2026.